**How to write the "What drives it" bullets in a Clinical Trial Forecast Summary**

The Summary of a report from the Clinical Trial Forecast skill, published in Anthropic's anthropics/life-sciences repository, contains "What drives it" bullets. The skill's style guide fixes how Claude should build them.

1. **Write 2–4 full sentences per bullet.** Cover three things: what the quantity is, what evidence pins it (named trials with their numbers), and what it does to the answer, given as the range.

2. **Name the quantity by what it is.** Parameter ids, Greek symbols, mixture or component labels, scenario codes and any other name the model invented are barred from the Summary and from the narrative prose. The reason given is that a reader outside the project cannot follow them. Explain each scenario in a clause. Ids and symbols go only in the appendix and the parameter table, where each is introduced once with its plain name.

3. **Set any headline claim in its evidence.** Give the primary source with its exact figure and condition. Add 2–3 named trials or programs, with ids, that actually did this or showed this number. This answers two of the reader's first questions, "is that real?" and "have others done it?". The third, "could this be a misread?", is left to the verification pass.

4. **Remove compression.** Compressed clauses, parenthetical number stacks and " — " chains are not allowed in these bullets.

5. **Keep sentences whole when editing.** Condensing must not save length by turning sentences into fragments. The copy-edit pass has room in the other direction: it may make a part up to 10% longer when splitting sentences costs that much.